When the local Microsoft 365 connector is absent from settings in Claude Desktop on 3P, one possible cause is a scope name that the app can't recognize. This built-in connector activates only from managed configuration, and a single unknown name is enough for the app to drop its entry during parsing. Check `main.log` for the line that identifies the rejected entry, then review each name in that entry's `scope` field.